After a sports-statistics agent delivers its final answer about a season, a stray "tell the user what you're doing" instruction is sometimes left at the end of the conversation. The developer checks for silence too early in the loop.

Anthropic's Python example for the Claude API (`claude-opus-5-6`) fixes the order. The loop exits first if `response.stop_reason` isn't `"tool_use"`. Next comes the user message with the tool results, and the reminder follows it. The silent-step counting and the limit of three reminders are reduced to `reminder_due` here:

```python
if response.stop_reason != "tool_use":
    break
messages.append({"role": "user", "content": results})
if reminder_due:
    messages.append(
        {"role": "system", "content": REMINDER, "clear_at": "next_user_message"}
    )
```

A finished turn thus gets neither results nor a reminder. The reminder is a turn-scoped system message, valid until the next user message, and it requires the beta `mid-conversation-system-clear-at-2026-08-21`.